An on-call incident triage bot runs on the Claude API with `prefix_mismatch_behavior` set to `"error"`. Its operators built an alert on failed requests and trust it to fire whenever earlier reasoning is lost. After a fallback from `claude-fable-5-1` to `claude-fable-5`, the alert stays quiet even though the earlier `thinking` blocks went unused.

The setting covers a different problem. `"error"` makes edits loud: it governs the prefix check, which tests whether the conversation before a thinking block is unchanged. It does not make a model switch loud, because the model check has no error setting and drops blocks the current model cannot read. To notice those drops, the bot can inspect the response. With the beta header on, each one is reported with this shape:

`{"type": "thinking_dropped", "reason": "model_binding_mismatch", "path": ...}`